What happens when a newly created Claude Code spend limit is reached, and which workspace the limit belongs to, can both be read from Anthropic's Compliance API feed at `GET /v1/compliance/activities`. The action appears in `limit_action` and the workspace's tagged ID in `workspace_id`, next to a numeric `limit_usd`. Any of these can be absent or null. They are fields of the `workspace_member_spend_limit_created` activity.